**Q: I want to add a second identity provider to our domain in Claude. One of our child organizations uses JIT, and we have Microsoft Login on. Does that matter?**

Both will block you. Giving a domain a second identity provider is called split domains, in beta for parent organizations enrolled in centralized management, on Enterprise plans and Claude Platform. A domain can't get a second identity provider while any organization under the parent uses just-in-time (JIT) provisioning, or while Microsoft Login is turned on for that domain.

Before you start, make sure every organization under the parent uses SCIM directory sync or invite-only provisioning, where admins add users by invitation. To turn off Microsoft Login, or to talk about split domains with JIT provisioning, contact your account team.